The feature called PDF support on Claude Platform takes a PDF that the developer supplies and answers questions about four kinds of content in it: text, pictures, charts, and tables. Typical jobs are analyzing a financial report along with its charts and tables, extracting key information from a legal document, helping translate a document, and converting what a document contains into a structured format. All active Claude models can process PDFs this way.